Whether an upload needs a specific name and content type decides how C# code passes data to the Claude Files API. If neither has to be set, a `Stream` or `byte[]` can be assigned straight to `File`, thanks to an implicit conversion. If the file should be named `"doc.pdf"` and typed as `application/pdf`, the code fills in `Stream`, `FileName` and `ContentType` itself. Either way, in Anthropic C# SDK 12.41.0 or later (no beta header), the resulting type is `BinaryContent`.

```csharp
FileMetadata meta = await client.Files.Upload(new FileUploadParams
{
    File = new BinaryContent
    {
        Stream = File.OpenRead("doc.pdf"),
        FileName = "doc.pdf",
        ContentType = new("application/pdf"),
    },
});
```